`iss`, `sub`, `aud`, `repository`, `repository_owner`, `ref`, `sha`, `workflow`, `actor` and `event_name` are claims found in a GitHub Actions identity token once it is decoded. Together they describe the workflow run, and an Anthropic federation rule (the Workload Identity Federation resource that admits runs to the Claude API) matches against them. A push to `main` might decode to:

```json
{
  "iss": "https://token.actions.githubusercontent.com",
  "sub": "repo:your-org/your-repo:ref:refs/heads/main",
  "aud": "https://api.anthropic.com",
  "repository": "your-org/your-repo",
  "repository_owner": "your-org",
  "ref": "refs/heads/main",
  "sha": "abc123...",
  "workflow": "CI",
  "actor": "octocat",
  "event_name": "push"
}
```